Someone who wants a small app that responds to what people enter, such as a coaching tool, a game, or a content generator, can describe it to Claude and let Claude write the code. Anthropic's infrastructure runs the result. Each person who opens it signs in with a Claude account and gets an instance of their own for asking questions or solving problems. Apps built this way are artifacts that call Claude directly, known as artifacts that use Claude.